The `/workspace` volume on a self-hosted Claude Managed Agents server is storage that holds a session's files apart from its sandbox, the container or pod where the agent's commands run. A session without this volume keeps its files only in the sandbox, so they go when the sandbox goes. Pausing an agent ends the sandboxes of its sessions, idle ones included, and unpausing doesn't restore files outside a `/workspace` volume.